The BlackRock Advisor Center connector for Claude, which financial advisors use for portfolio analytics, exposes seven tools whose names begin with `analyze_`: `analyze_characteristics`, `analyze_esg`, `analyze_fund_health`, `analyze_opportunities`, `analyze_portfolio`, `analyze_risk`, and `analyze_scenarios`. The tool list on its claude.com marketplace page also contains `compare_performance` and `project_wealth`. The page gives these tools by name only.